Sign-in settings written in `managed-settings.json` can be ignored on a device that is also under MDM. Claude Code disregards them whenever it would pick the MDM policy (the macOS plist or HKLM registry key) ahead of the file. Combining managed sources is no workaround, because the file's values stay ignored with `managedSourcesBehavior` set to `"merge"` too. On machines with both sources, the MDM policy is where the login keys go.